Plugin-dev's skill-development checklist for Claude Code plugin skills opens with four structure checks. A SKILL.md file must exist with valid YAML frontmatter. That frontmatter must include both a `name` field and a `description` field. The Markdown body below it must be present and substantial. Finally, every file that the skill refers to must actually exist.